Priya inherited a small app that runs inside Zoom, and it stopped working the night before a demo. She was about to spend hours stepping through code, but wanted a short list of the usual suspects first.

The Zoom Apps SDK 5-Minute Preflight Runbook is built for that moment. It is the file `RUNBOOK.md` in the `zoom-apps-sdk` skill of the partner-built Zoom plugin, found in the anthropics/knowledge-work-plugins repository at `partner-built/zoom-plugin/skills/zoom-apps-sdk/RUNBOOK.md`. It is meant to be used before deep debugging, because it catches common Zoom Apps integration failures quickly. It covers app type and context, domain allowlisting, OAuth, SDK capabilities, the development tunnel, quick probes, a decision tree and SDK choice.

The runbook is an operational convention that is recommended, not a required skill file. The agent-skill standard entrypoint is `SKILL.md`, which also serves as a navigation convention for larger skill docs.